`disabledBuiltinTools` is a Claude Desktop managed configuration key that can hold entries of the form `WebFetch(domain:…)`, where a domain follows the colon. Release v20.24353.0 (2027-01-05) made these entries apply to web fetch in three places: chats, tasks, and Code sessions. One such entry therefore covers all three kinds of session from that version on.